**Q: Which does Claude check first for on-hand parts during containment in Claude for Manufacturing, the ERP or the inventory data? And what if we never supplied the inventory data?**

The `ncr-writeup` skill, which writes nonconformance reports in Anthropic's Claude for Manufacturing plugin, tells Claude to read the `inventory` tab before the ERP (enterprise resource planning system). That tab shows on-hand quantity by part and location, and its rows are where the skill looks for parts at a cell or machine and for parts at a warehouse or cage. If the tab is absent, Claude is not to conclude that stock is empty. The skill's reference puts it in one sentence: "A missing tab is not zero on hand."